Bedrock model IDs follow a different format, according to the CLAUDE.md of Claude Cookbooks (anthropics/claude-cookbooks). It lists these base IDs:

- Opus 5.5: `anthropic.claude-opus-5-5`
- Sonnet 5.5: `anthropic.claude-sonnet-5-5`
- Fable 5.1: `anthropic.claude-fable-5-1`
- Haiku 5.5: `anthropic.claude-haiku-5-5`

For global endpoints, which the file recommends, `global.` is prepended, giving `global.anthropic.claude-opus-5-5`. These IDs apply to Bedrock's Messages-API endpoint. Integrations that only go through InvokeModel, for example `boto3` `invoke_model` or fine-tuning jobs, take the dated form instead, such as `anthropic.claude-haiku-4-5-20251001-v1:0`.